The spend cap is a repository setting for Claude Code's PR Steward, changed in the repository's **Edit** dialog on the **Claude Ship** page. When PR Steward reaches the cap on a pull request, it stops on that pull request, and spend can pass the cap before it does. A person with write access can start it again, with the full cap available. After more than about a week of work on one pull request, PR Steward can start a new cloud session, and the full cap then applies again.